**Create a plugin says `409 plugin_name_taken`, but nobody else uses that name. And a different upload gave me a `404`. What do I check?**

For the `409`, suspect yourself first: your own earlier attempt may have made the plugin, so check that before anything else. For other `409` responses, follow the failure guidance for the endpoint you called, Create a plugin or Create a version.

For the `404`, verify the IDs you sent and the other causes of a `404` in the Plugins API. If none fits, treat the response as a `5xx` and find out whether the upload was stored before sending it again.

With both statuses, the request that received them almost never stored the upload. That is weaker than "never", which is why these checks matter.